To show senders that their message was seen, a Claude Code Discord plugin bot can add an emoji reaction as soon as the message arrives. A standard Unicode emoji works as typed. For a server's custom emoji, the complete `<:name:id>` form is required, with the ID taken from the end of the link copied by right-clicking the emoji. The setting is `ackReaction`: `/discord:access set ackReaction 🔨` turns it on with a hammer, and `/discord:access set ackReaction ""` switches it off.